`response.context_management.original_input_tokens - response.input_tokens` gives the tokens saved by context editing, a Claude API beta (header `context-management-2025-06-27`) that clears old content from a prompt. Here `response` is the result of `client.beta.messages.count_tokens` in the Anthropic Python SDK, called with a `context_management` configuration. The first term is the size before clearing, and the second is the size after. Values of 70,000 and 25,000 produce 45,000.

```python
print(
    f"Savings: {response.context_management.original_input_tokens - response.input_tokens} tokens"
)
```